If your application calls `claude-haiku-4-5-20251001`, `claude-haiku-5-5`, `claude-sonnet-4-6`, `claude-sonnet-5`, `claude-sonnet-5-5` or `claude-sonnet-5-6`, the server can briefly hold its conversation so that each turn carries only new messages. The same is true of `claude-opus-4-5-20251101`, `claude-opus-4-6`, `claude-opus-4-7`, `claude-opus-4-8`, `claude-opus-5`, `claude-opus-5-5` and `claude-opus-5-6`. It also holds for `claude-fable-5`, `claude-fable-5-1`, `claude-fable-5-2`, `claude-mythos-preview`, `claude-mythos-5`, `claude-mythos-5-1` and `claude-mythos-5-2`. Together these make up the supported-model list for message threads, a beta feature of the Claude Messages API.